**Q: My client tool returns a download link with an API key in it, and web fetch rejects it. Tool results are allowed sources, so what gives?**

A separate credential rule applies. The Claude API's web fetch tool refuses any URL that looks like it contains a credential, such as an API key or password, and returns `url_not_allowed`. The exception is when that credential also appears in the system prompt or in the text of a user message. Appearing only in a tool result doesn't qualify, which is your situation.

To fetch the link, include it in a user message.

Keep the two checks apart: the system prompt counts as a place where you supplied the credential, but a URL found only in the system prompt still isn't fetchable.